Wen builds firmware tools and wants one task done on his own laptop, while the rest of his tasks keep going after he shuts the lid. He assumed he would have to launch and watch the laptop task separately.

A Claude Code project, in public beta on Pro, Max, Ultra, Team, and Enterprise plans, covers both cases. Each task runs as a thread, and every thread is a cloud session unless Wen lets Claude run it on his machine. Cloud threads keep going after he closes the laptop. For the local task, the project uses Remote Control, the feature that connects claude.ai to a Claude Code session running on his computer. Wherever the thread runs, in the cloud or on the laptop, Claude starts and tracks it instead of Wen.